The team behind an agentic coding product, one that refactors repositories on its own, moves from Claude Fable 5.1 to Claude Fable 5.2 and runs it at a high effort setting. Session costs look different, and the logs show helper agents being launched to check work that the main agent has just done.

Those helpers are subagents. In an agentic coding product at higher effort levels, such as `xhigh` and `max`, Anthropic observed Claude Fable 5.2 starting subagents to review its own work. Claude Fable 5.1 didn't do this on the same tasks. The difference matters for budgets, because subagents can account for a large part of what a session costs.

When moving such a product to `claude-fable-5-2`, set expectations for subagents, re-run the comparison of effort levels on the product's own evals, and re-baseline cost and latency.